`anthropic.BetaManagedAgentsSessionStatusTerminatedEvent` is the Go SDK (beta) event type for the terminated status of a Claude Managed Agents session. When it appears on the event stream, exit the loop. Its case in the type switch needs no condition: a labeled `break` leaves the loop directly, and `stream.Err()` is checked afterward.

```go
events:
for stream.Next() {
    switch stream.Current().AsAny().(type) {
    case anthropic.BetaManagedAgentsSessionStatusTerminatedEvent:
        break events
    }
}
if err := stream.Err(); err != nil {
    panic(err)
}
```